HubSpot reported that complex technical troubleshooting fell from 3-5 days to under an hour with Claude. The saving applied when its customer success managers (CSMs) used Claude to troubleshoot customer escalation workflows directly. HubSpot derived the figure from its own internal analysis through 2025 and presents it as illustrative only, noting that results differ with configuration, usage and context.